`"toolset_name": "browser"` appears on every call that Claude makes with the Claude API's browser toolset (`browser_toolset_20260801`), and it must come back on every result. An application that handles these calls itself executes them in the order received, then puts one `tool_result` per call into the next `user` message, each echoing that field. No call may go unanswered: leaving one out causes the next request to be rejected.